**What is the HubSpot entry in the Claude marketplace for?**

It is an integration that brings HubSpot customer context into Claude. The listing lives at claude.com/marketplace/plugins/hubspot and carries the tagline "CRM context for every answer, insight, and action." CRM here means customer relationship management data, the records HubSpot holds about contacts, companies, deals, tickets and campaigns. The page offers an "Add to Claude" button and names the tools the integration provides, such as `search_crm_objects` and `manage_crm_objects`. With the integration added, that customer information can be searched and updated from inside Claude.